`anthropic-version` and `anthropic-workspace-id` are two headers that the Claude API's Create Action URL endpoint accepts. Each takes a string value, and each is optional. The endpoint, `POST /v1/user_profiles/{user_profile_id}/action_urls`, creates a link that sends a user profile's end customer to the Verification Portal. In a curl command, the version header is written as follows:

```bash
-H 'anthropic-version: 2026-10-21'
```